A student building a Zoom camera effect for a hackathon sees her first drawing attempt throw an error now and then, and she wants the code to try again without hammering the client.

Camera Mode in the Zoom Apps SDK Layers API runs on CEF (Chromium Embedded Framework), which takes time to initialize, so early draw calls may fail. The Layers API reference in the Zoom plugin's zoom-apps-sdk skill (anthropics/knowledge-work-plugins) treats listening for `onRenderedAppOpened` as the best approach and offers retrying with exponential backoff, where each wait doubles, as a fallback:

```javascript
async function drawWithRetry(drawFn, maxRetries = 5) {
  for (let i = 0; i < maxRetries; i++) {
    try {
      await drawFn();
      return;
    } catch (error) {
      if (i === maxRetries - 1) throw error;
      await new Promise(r => setTimeout(r, 200 * Math.pow(2, i)));
    }
  }
}
```

After failed attempt `i`, the helper waits `200 * Math.pow(2, i)` milliseconds, starting at 200. If the last attempt fails, it rethrows the error.